**Q: Whose model does a listed agent run on in Claude Managed Agents: its own, or the lead's?**

Its own. An agent that you created earlier and then listed in the lead's `multiagent` block is called a predefined agent, and it keeps its full configuration: model, system prompt, tools, MCP servers, and skills. Where you list it decides how it can be used. Agents in `subagents.predefined_agents` are ones the lead can delegate tasks to directly. Agents in `workflows.predefined_agents` are available to a workflow, the program the lead writes to run many agents in the background. An inline agent, by contrast, uses the lead's model and tools. Managed Agents is in beta, and these settings belong to the `multiagent_20261001` type, which isn't available on Amazon Bedrock.